Telling real Anthropic-hosted agentic browser traffic from an imitation takes more than reading a header, since any sender is able to copy the User-Agent value. For these browsers, which some Claude products use to complete users' tasks, the check that matters is the originating IP address. A site owner should treat a request as genuine only after finding that address among those published at https://claude.com/.well-known/sail under the name Claude-Agent.